**Is going from 0.2.0 to 1.0.0 of the google-cloud-sdk package a safe drop-in upgrade?**

We've been running 0.2.0 of the package from Anthropic's TypeScript SDK, and 1.0.0 came out just a day later, so I figured it was mostly a version-number bump.

Don't treat it as one. Version 1.0.0 (2026-10-21) of the google-cloud-sdk package in anthropics/anthropic-sdk-typescript added support for the new API version 2026-10-21, and the changelog listed that change under breaking changes as well as under features. The one-day gap after 0.2.0 (2026-10-20) doesn't change that classification: the API version support was the release's breaking change, so plan the upgrade to 1.0.0 with that in mind.